**PayPal `transaction_type` values `T1107` and `T1114`**

`T1107` and `T1114` are the `transaction_type` values that mark PayPal refunds, according to the settlements reference in the month-end-prep skill of Anthropic's Small Business plugin. Refunds carry negative amounts and should offset the original sale. The reference says not to flag a refund as a discrepancy against the QuickBooks register unless there is no corresponding QuickBooks credit.